While converting an AWS KMS key policy into a template, a developer at a fleet-maintenance software company tidies it up by placing both checks under one operator. The two lines looked alike, so merging them seemed harmless.

The workspace-limited policy for customer-managed encryption keys (CMEK) on Claude Platform uses a different operator for each check, and the template should match it:

```json
"Condition": {
  "StringEquals": {
    "kms:EncryptionContext:anthropic:org_uuid": ["<ORGANIZATION_UUID>"]
  },
  "StringEqualsIfExists": {
    "kms:EncryptionContext:anthropic:compartment_uuid": ["<COMPARTMENT_UUID>"]
  }
}
```

In the `AllowAnthropicCMEKCrypto` statement, the Anthropic organization ID sits under `StringEquals`, keyed by `kms:EncryptionContext:anthropic:org_uuid`. Compartment IDs, which identify the workspaces allowed to use the key, sit under `StringEqualsIfExists`, keyed by `kms:EncryptionContext:anthropic:compartment_uuid`. Both values are arrays, and the compartment array holds an entry for every workspace that uses the key.